"What do we get for free?" and "what does paying more buy?" are separate questions about speeding up a Claude API workload, and each has its own answer. For the first, look only at eligible setups (those passing the quality, second-wait and cost requirements) whose cost per task stays at or below the current setup's, and take the fastest on the chosen wait. For the second, compare that one with the fastest eligible setup overall and read the gap. These two picks are the two results that a measured latency search reports side by side.